Compaction triggered at 50,000 input tokens on Anthropic's 20-issue triage job and at 80,000 on its long variant, both run on Claude Sonnet 5 on August 19, 2026. Context editing also had separate settings per job. On the 20-issue job it cleared at least 2,000 tokens once the prompt passed 20,000; on the long job it cleared at least 40,000 once the prompt passed 50,000. It kept the three most recent tool uses. These values are the settings of that context lifecycle measurement, so its cost results apply to these thresholds.